**The Enable Claude Tag in this channel switch**

**Enable Claude Tag in this channel** is the per-channel switch that determines whether Claude Tag responds in a Slack channel. While it is off, Claude replies "Claude is disabled in this channel. Your admin can re-enable it here." The off state has three possible origins. It can be set on the channel's own page in Claude Tag admin settings, inherited from the channel's workspace, or inherited from the **Slack** page when that page's **Respond in all channels** switch is off. This applies where the **Slack** page uses per-channel switches rather than a single **Respond in channels** switch.